On failures that cluster by operator, the root-cause-capa skill in Claude for Manufacturing says to name the pattern, not the person's competence. It contrasts two readings of the same evidence. "The operator misread the print" is a symptom. "Two revisions of the print were in circulation and the shop copy was not controlled" is a root cause. The skill holds that an investigation terminating on a named individual has almost always stopped one question early.